An engineer at a wind-farm operator is exposing a turbine-telemetry MCP server to claude.ai. The cluster that will host the connection can't be given access to `api.anthropic.com`, and she must decide who makes the certificates.

A Claude Enterprise MCP tunnel offers three options, and the rule is to take the first that fits:

1. **Your own server certificate**, when the certificate authority (CA) key must stay out of the deployment. She would create a dedicated CA, then issue and renew the certificate herself.
2. **Your own CA**, when the deployment can't have a setup token or access to `api.anthropic.com`. She creates the CA, and its key is in the deployment.
3. **Setup token**, when neither fits. The CA key is in the deployment here too.

If the key may live in the cluster, her choice is **Your own CA**.